The eval's noise floor sets the bar for spending a round in one example plan for hill-climbing, where a Claude-powered app is edited and rescored on a fixed eval. Only changes big enough to show above that floor qualify. A rewritten section or a new rule does, while a reworded line does not. The same example uses its early rounds for exploration, trying different levers (tool descriptions, the system prompt and `effort`) to learn where the headroom for improvement lies.